# Troubleshooting the Claude Cowork message sweep

The message sweep is a Claude Cowork workflow in which Claude reads your unread messages through connectors (links to your tools), groups them by topic and drafts replies.

**Teams chats or Outlook threads are absent.** Check that the Microsoft 365 connector is connected. It is the connector through which Claude sweeps Teams chats and Outlook threads for the daily roundup.

**Slack and Gmail drafts were saved, but nothing appears in Teams.** This is expected. Claude is able to save drafts in Slack and Gmail and is unable to do so in Microsoft Teams. Look in the Cowork chat for the Teams replies.

**There is no file for yesterday's sweep.** A working folder is optional for this workflow, since it runs almost wholly on connectors, and a sweep run without one lives only in the chat. Grant Claude access to a notes folder in the Claude desktop app, such as `Notes / Inbox-Sweeps`, and each day's sweep is stored as a searchable file such as `sweep-2026-04-24.md`.

**Drafts appear for messages that needed no answer.** Ask Claude to label each topic as needs a reply, needs reading or FYI, and to draft for the first group only. Drafts then land just where you would type a response, and everything else can be skimmed.

**The drafts are long and do not sound like you.** Add a length limit, such as "three sentences or fewer." A short draft stays close to your voice and takes only a quick edit before sending, unlike a paragraph you would never write yourself.